**The native messaging host configuration file**

The native messaging host configuration file, `com.anthropic.claude_code_browser_extension.json`, is something Claude Code installs the first time you enable its Chrome integration. Chrome reads this file when it starts up. For that reason, if Claude Code doesn't detect the Claude in Chrome extension on your first attempt, restart Chrome so that it picks up the newly installed configuration.